Taktile is, in the words of its listing in the Claude marketplace on claude.com, "the AI decision platform for financial services." The listing names four kinds of teams that use it: credit, fraud, onboarding and compliance. According to the same description, these teams build, run and monitor automated decisions in Taktile, and the logic behind those decisions can include AI models and Taktile Agents.